A mobile team has two separate wishes. Tomás, a reviewer, wants to leave a comment on a pull request and have the change made for him. Lena, the team lead, wants a job that starts without anyone asking, whenever something happens in the repository.

The Claude Code GitHub Action, which runs Claude Code inside a repository's GitHub workflows, covers both because it can be triggered in two ways. Tomás mentions `@claude` in a pull request or issue comment:

```text
@claude fix the off-by-one error in the pagination helper
```

A mention like this has Claude analyze code, implement changes and push commits. Lena takes the second route. She gives the Claude Code GitHub Action a prompt, and the action runs that prompt automatically on any GitHub event, so nobody needs to type a comment first.